**Code review: a Google Cloud client in the Anthropic PHP SDK**

*Change description:* "Move our PHP service to Claude Models on Google Cloud (Anthropic managed)."

```php
$client = Anthropic\Vertex\Client::fromEnvironment();
```

**Comment 1: the class does not match the goal.** The Anthropic PHP SDK has two Google Cloud clients. The line above is the correct way to reach Claude Models on Google Cloud (Google managed): that variant uses `Anthropic\Vertex\Client`, created with `::fromEnvironment()`. The description names the Anthropic managed variant, whose class is `Anthropic\GoogleCloud\Client`.

Suggested replacement, where `$workspaceId` holds the team's workspace ID:

```php
$client = new Anthropic\GoogleCloud\Client(workspaceId: $workspaceId);
```

**Comment 2: the workspace can come from the environment.** Passing `workspaceId` to the constructor is one of two supported routes. The other is setting the `ANTHROPIC_GOOGLE_CLOUD_WORKSPACE_ID` environment variable, which would suit this service if its deployment already configures it that way.

**Comment 3: a package is missing from the change.** `Anthropic\GoogleCloud\Client` requires `google/auth` as a soft dependency, an additional package that this client needs beside the SDK. Please add it:

```bash
composer require "google/auth"
```

For comparison, the Claude Platform on AWS client, `Anthropic\Aws\Client` (beta), has the same kind of requirement on `aws/aws-sdk-php`, but that package is not the one this client calls for.

**Comment 4: record the release status.** `Anthropic\GoogleCloud\Client` is in beta, and the change description should say so.